Embedding industry and domain knowledge like tax and legal into AI platforms and products was KPMG's strategy as of November 2026, a shift that Todd Lohr, KPMG US Head of Client Technology & Innovation, called "another pivot point" in his interview with Anthropic. He placed two earlier stages before it. Over the preceding three years, KPMG had brought general intelligence to its clients and its own workforce. A decade back, the emphasis had been on predictive analytics, machine learning, and bespoke large language model applications built for clients.